Every second Friday, Fatima ships a new version of her team's desktop app using a twelve-step checklist. She considered putting the steps into the session-wide instructions that govern how Claude Code responds, but she does not want release talk shaping an ordinary bug fix on a Tuesday.

Her instinct is right. An output style, Claude Code's feature for setting role, tone, and format, applies to every response in a session. Instructions for one kind of task, such as a release checklist or a review procedure, belong in a skill.

Claude loads a skill only when Fatima invokes it or when the task matches, so unrelated responses are left alone. She writes the twelve steps as a skill and invokes it on release day. If one step must happen every time without exception, that step calls for a hook, which Claude Code runs itself.